**`session.updated` is a partial payload**

`session.updated` tells a Claude Managed Agents client that a session update changed at least one field. The event holds only the fields that changed, so it is not a full copy of the session. A field missing from the payload was simply not changed by that update. Removal of the budget is shown explicitly: the event carries `budget: null`.